Seeding a Claude Managed Agents memory store (beta) means pre-loading it with reference material before any agent runs. The step is optional. In the Python SDK, you pass the store's ID, a `path` and the `content` to `client.beta.memory_stores.memories.create`:

```python
store = client.beta.memory_stores.create(
    name="User Preferences",
    description="Per-user preferences and project context.",
)
client.beta.memory_stores.memories.create(
    store.id,
    path="/formatting_standards.md",
    content="All reports use GAAP formatting. Dates are ISO-8601...",
)
```

The call creates one memory, a text document that the given path addresses inside the store.